**The `-p` flag in Claude Code GitLab jobs**

`-p` is the Claude Code CLI flag that provides instructions inline. In a GitLab CI/CD job (the integration is in beta), the text after the flag tells Claude what to do in that run:

```bash
claude -p "Review this MR"
```

Here "MR" means merge request. The command belongs in the `script` part of the job in `.gitlab-ci.yml`. Exact flags may vary by version of `@anthropic-ai/claude-code`, and `claude --help` shows the supported options.